`event_delta` and its companion `event_start` are stream-only events in Claude Managed Agents (beta). As live previews, they announce an upcoming event and carry pieces of assistant text while the model is still generating. The server does not store them. Neither type appears in `GET /v1/sessions/{id}/events`, and neither appears in the event history of any session thread. A client that missed some deltas has no way to request them again, and relies on the buffered `agent.message` event, which is the authoritative record of the text.